**Q: If a serious adverse event clearly isn't caused by the drug, or it's already listed in the investigator brochure, the investigator can skip the immediate report, correct?**

That is incorrect. Under 21 CFR 312.64(b), as quoted in the FDA clinical protocol template of Anthropic's clinical-trial-protocol skill, an investigator "must immediately report to the sponsor any serious adverse event, whether or not considered drug related, including those listed in the protocol or investigator brochure." The report must also include an assessment of whether there is a reasonable possibility that the drug caused the event. The same regulation handles serious events that are study endpoints differently: those are reported in accordance with the protocol unless evidence suggests a causal relationship with the drug.